A product manager at a mobile carrier is writing a proposal and is unsure of its scope. One idea helps subscribers switch plans, and the other helps staff manage prices. She wonders whether these count as the same kind of system.

Anthropic's guide to commerce agents (September 2, 2026) puts both under one definition: a commerce agent is "an agent that simplifies buying and selling across an online catalog."

The guide then describes two sides. Consumer-facing agents search, compare, substitute and assemble the order, which could be a retail cart, a travel itinerary, a mobile plan change, or seats held for a show. Business-facing agents answer questions about sales, run promotions and campaigns, and manage inventory and pricing. Her plan-switching idea belongs to the consumer side and her pricing idea to the business side, and both are commerce agents.